Suppose a prompt opens by plainly stating the task Claude should perform, says precisely what is wanted with no circling around the point, and sticks to words that any reader could follow. A prompt with those three qualities meets the standard that Claude Academy's "Building with the Claude API" course calls being clear, one of its two principles for a prompt's first line alongside being direct.